Clamping is a step to apply to Claude's pixel coordinates before rescaling them. It limits each value to the dimensions of the resized image that the Claude API processed, so a point slightly outside that image cannot map outside the original. In this Python example, `resized_w` and `resized_h` hold the resized size before padding:

```python
x = min(max(x, 0), resized_w)
y = min(max(y, 0), resized_h)
rel_x, rel_y = x / resized_w, y / resized_h
```